**My guard script was missing, and Claude's code ran the command anyway. How do I make a broken hook stop the call?**

Use a `command` or `http` hook for the `PreToolUse` check and add this setting:

```json
"onFailure": "block"
```

This applies to Code Mode, the experimental Claude Code feature in which Claude writes JavaScript that makes tool calls. On v2.1.329 or later, `"block"` refuses a call from code whether the hook times out or fails another way, such as a missing script. Check whether the same hook appears in more than one settings file. If several files have it, give it the same `onFailure` value in each of them.